**Q: Two of us disagree about which prompt version is better for our Claude support chatbot, and we're both going on gut feel. How should this be settled?**

Settle it with an evaluation. Prompts often require testing and optimization before they are production ready, and readiness is determined by evaluating the chatbot's performance through a systematic process. That process combines quantitative methods with qualitative ones, so neither numbers alone nor impressions alone make up the whole assessment.

Build a strong empirical evaluation on the success criteria that you defined for the chatbot. Once it exists, you can run both versions against the same criteria, and it allows you to keep optimizing the prompts afterward.